Two things change for code that splits a Claude turn across responses. First, tool calls may be spread over the turn, so the final `tool_use` response is not the only place to look, and calls from a `refusal` or `schema_enforcement_failed` response must not be run. Second, streaming through the SDK's helpers differs from reading raw events: the helpers relocate an unfinished block to `incomplete_content`. Both behaviors occur under Resumable Messages, in beta with the header `resumption-2026-10-08`, which sets out dedicated rules for the SDK and for tools.